When may a company tell its customers that their Claude requests have zero data retention? Four conditions must hold first: access is on, the customers' eligibility is recorded, they have been marked, and their traffic has been moved. Reaching that point starts with obtaining the terms, continues with an admin's acceptance, and ends with the eligibility check and traffic move. That sequence is the ZDR setup for end customers on Claude Platform, Claude Platform on AWS, and both the Anthropic-managed and Google-managed forms of Claude Models on Google Cloud.